**Q: Our sales team wants a copy of the company list that Anthropic uses for zero data retention, so they can pick prospects. Is that allowed?**

No. Anthropic's eligibility list is confidential under your Agreement with Anthropic, and it has one permitted use: checking which of your customers ("end customers") are eligible for zero data retention (ZDR) on Claude. Share it only with people inside your organization who need to see it to do that check.

Anthropic publishes the list as a series of versions. Each version is one complete CSV file, and each has its own ID that begins with `elst_`, for example `elst_011CZkZEw1jJdr7oATSiWoB2`. Your company gets the list only after it accepts the Platform Zero Data Retention terms.